An Admin API key scoped only to `read:org_audit` or `read:compliance_org_data` cannot validate a plugin marketplace `.zip` for a Claude Enterprise organization. One of two plugin scopes is required, and `read:plugins` is enough, though `write:plugins` works as well. These are the accepted credentials for `POST /v1/organizations/plugin_marketplaces/validate_archive`, the Plugins API's Validate Plugin Marketplace Archive endpoint, which organizations with HIPAA readiness enabled cannot use.